Developers seeking a balance of price, performance and speed were given two new choices by Anthropic on December 3, 2024, each matched to a type of workload. For high-volume, repetitive use cases, Anthropic pointed to Claude 3 Haiku distilled from Claude 3.5 Sonnet. For general use cases, it pointed to latency-optimized Claude 3.5 Haiku, which runs on AWS Trainium2. The starting point for either was the Amazon Bedrock console, as both were offered in preview in Amazon Bedrock.